**I'm assuming the Unsplash plugin for Claude only searches photos. Correct?**

No, photo search is one of several search tools that the Unsplash plugin's listing in the Claude marketplace names. Alongside `search_photos`, the plugin provides `search_illustrations`, `search_collections`, `search_users`, `search_related` and `search_by_image`. It also includes a tool called `upload_image_for_search`. That makes six tools whose names begin with `search_`, plus the upload tool, covering photos, illustrations, collections, users, related items and search by image.